# The Catch-Up Procedure Explained: Why Each Step Exists (Managed Agents, C#)

*Catching up* is what a C# client for Claude Managed Agents (beta) does after its event stream drops: it learns what happened during the gap and then rejoins the live session.

```csharp
var events = client.Beta.Sessions.Events;
using var stream = await events.WithRawResponse.StreamStreaming(session.ID);
var status = (await client.Beta.Sessions.Retrieve(session.ID)).Status;
var history = (await events.List(session.ID)).Paginate();
```

**Why the stream comes first.** A stream delivers only events that occur after it connects, and plain `StreamStreaming` doesn't connect until it is read. `WithRawResponse` opens the connection before the status and then the history are fetched. The history's items have the `.Value` types that stream events have.

**Why there is an exit check.** A finished session sends nothing that would break the reading loop. The client has to recognize the end itself:

| Finding | Action |
|---|---|
| Session is `terminated` | Stop |
| Newest status event is an idle other than `requires_action`, with no later `user.message` or `user.define_outcome` | Stop |
| Not `terminated`, and the newest status event is a `requires_action` idle | Continue |
| Not `terminated`, and a `user.message` or `user.define_outcome` follows the idle | Continue |

**What continuing involves.** The client works out which calls are still waiting from the entire history and answers them. Events that lack `ProcessedAt` are left out of this judgment, and they are not marked as handled, so the skip in the last step doesn't apply to them. A call whose result failed to send also appears to be waiting, and it must not be started again.

**Why IDs are checked last.** The stream was already open while the history was being read. When the client finally reads it, any event ID that was handled earlier is skipped.